Security and technical leaders who are scaling Claude Code need to scope the risk and then put limits on it. A five-chapter document covers that sequence, with two chapters on scoping followed by three on bounding. It addresses Claude Team and Enterprise customers, though it says its principles and local controls also hold for organizations using Claude via a cloud provider such as Microsoft Azure, Google Cloud, or AWS. Published on claude.com with the date November 23, 2026, it is titled "The enterprise guide to securing coding agents."